What do pK–12 educators really need from AI, what worries them about adopting it, and what do they hope to achieve with it? Research with educators on those needs, concerns, and aspirations informs a course that Anthropic created in partnership with Teach For America. Offered on Claude Academy, it is titled AI Fluency for K-12 Educators.